"Claude for Work: Unlocking the power of Claude with research and the Google Workspace integration," Anthropic's on-demand webinar, includes material aimed at administrators. Among the things that attendees will learn, the webinar page lists implementation guidance for administrators who are enabling Research and the Google Workspace integration across their organization. The page also says that attendees will get guidance on using these tools within their organization.